# How to pick a Microsoft Foundry hosting option for Claude Desktop on 3P

Claude Desktop on third-party (3P) mode can use Microsoft Foundry as its inference provider. Foundry offers Claude models in two hosting options, named Hosted on Azure and Hosted on Anthropic. You select one when you configure the model deployment in Microsoft Foundry.

**1. Note what both options share.** The app sends conversation content only to the inference endpoint you configured and keeps it on the local device. Whichever option you take, Anthropic operates the Claude models and handles conversation data as an independent processor for Microsoft, and Anthropic's data use terms apply to your use of Claude through Foundry.

**2. Look at Hosted on Azure.** Inference runs in a service that Anthropic operates on Azure infrastructure. That service is not in your Azure tenant. Data falls into two groups:

- Prompts and completions are processed on Azure infrastructure, and retained content is stored there. Retained content includes anything that Anthropic's safety systems flag for Anthropic to review.
- Operational data, meaning records that hold no prompts or completions, is stored on Anthropic's systems outside Azure. Safety classifier scores, identifiers, and usage and billing data are examples.

**3. Look at Hosted on Anthropic.** Prompts and completions travel to Anthropic's own infrastructure, and inference runs there.

**4. Decide on infrastructure.** The difference between the options is whose infrastructure processes prompts and completions: Azure's or Anthropic's. Anthropic remains the operator in both cases, so the choice does not change who runs the models.

**5. Apply the choice in Foundry.** Set the hosting option on the model deployment in Microsoft Foundry, and configure Microsoft Foundry as the provider for Claude Desktop on 3P.